**Which C# method posts events to a Claude Managed Agents session, and which `using` do I need?**

The method is `client.Beta.Sessions.Events.Send`. It takes the session's ID and a parameters object whose `Events` list holds the events to deliver, each a `BetaManagedAgentsEventParams`. The event types are in the `Anthropic.Models.Beta.Sessions.Events` namespace. User messages, tool confirmations and custom tool results all go through this method, so a small helper saves repetition:

```csharp
using Anthropic.Models.Beta.Sessions.Events;

var events = client.Beta.Sessions.Events;
Task Send(BetaManagedAgentsEventParams e) => events.Send(session.ID, new() { Events = [e] });
```

You don't set the beta header yourself, because methods under `client.Beta` add it. Open the session's event stream through `WithRawResponse.StreamStreaming` before the first send, since a stream delivers only later events.